**I'd like one Opus, one Sonnet and one Haiku all on the same version number for a tidy comparison. Can I use 5.6 across the board?**

Version 5.6 covers only two of those families: `claude-opus-5-6` and `claude-sonnet-5-6`. No Haiku 5.6 appears among the current Claude models, and building such an ID by analogy would be a guess, which leads to API errors.

For a matching trio, pick 5.5. It exists as Claude Opus 5.5 (`claude-opus-5-5`), Claude Sonnet 5.5 (`claude-sonnet-5-5`) and Claude Haiku 5.5 (`claude-haiku-5-5`). All five of the 5.5 and 5.6 models are Active on the Claude API, each with a 1M-token context window and a 128K-token max output, so token limits stay constant whichever set you compare.